To save money, the developer of a homebrewing assistant throttles a housekeeping script that lists and removes stored recipe books, believing each call adds to the bill. Meanwhile, the app attaches a long brewing manual to every single chat request.

On Claude Platform's Files API, the cost sits in the opposite place. File operations (upload, list and delete) are free. File content that is used in a message is billed as input tokens. A Messages API request that references the manual by its `file_id` therefore pays for that content, even though the upload itself cost nothing.

The housekeeping script needs no throttling on cost grounds. In the TypeScript SDK (0.119.0 or later, no beta header), its free calls are `client.files.list()` and `client.files.delete(...)`. The spending to review is in `client.messages.create`, where the manual should be attached only when a question needs it.